**How do I pick out new and removed files after a Bash command?**

*Hi! My Claude Code PostToolUse hook gets the changed paths fine, but I'd love to know which ones are brand new or gone without digging through diffs.*

Look at `createdFiles` and `deletedFiles` inside `tool_response.bashEditDiff`, the record of what a Bash command changed in a Git repository. Both are arrays, for example `["/path/to/src/new.ts"]`, drawn from the paths in `changedFiles`. They contain the ones Claude Code can tell were created or deleted.

Each field is absent when it would be empty, so your script should handle a missing key instead of expecting `[]`. These two fields need Claude Code v2.1.335 or later, newer than the v2.1.269 that `bashEditDiff` itself requires. The whole list is a best-effort public beta.